**Q: I have an MCP server with some prompts defined on it. What does my client need to be able to do to use them?**

Two things. An MCP (Model Context Protocol) client with prompt functionality can list every prompt that the server makes available, and it can retrieve one specific prompt with variables interpolated into it, meaning that the values you supply are filled into the prompt text. In the Python client built in the Claude Academy course on Claude with Google Cloud's Vertex AI, these jobs belong to two methods: `list_prompts` discovers what the server offers, and `get_prompt` fetches a single prompt by name along with its argument values. The course treats prompt support as the final step in building that client.